**A reminder that vanishes on the next request**

Consider a harness that adds a `<reminder>` text block to the latest user turn, receives a reply from Claude Fable 5.1, and strips the reminder before the following call. The reply's thinking block was signed against a conversation containing that reminder. Claude Fable 5.1 has preserved thinking, so the Claude API recomputes the record from what is sent and finds a mismatch, invalidating the later thinking blocks. Status lines and token counts that are regenerated each request fail in the same way. In a preserved thinking code review, this cause is called injection.